Everything worked on Kenji's Linux workstation until he typed `claude-science update`. Now `claude-science serve` stops with a `Sandbox unavailable` error, and he wants yesterday's setup back.

When the Claude Science desktop app fails after an update with `bwrap not found in`, `bwrap was found on PATH at`, or `socat is required for Linux sandbox networking`, going back to version 0.1.70 is an option. From version 0.1.71, the app runs the sandbox dependencies bubblewrap and socat only from system folders or an approved copy and doesn't search PATH. The rollback has a limit: if Anthropic requires a later version, Claude doesn't reply on 0.1.70 until he updates. The alternative is installing both packages with his distribution's command. The desktop app has closed, with access ending December 16, 2026 (January 8, 2027 for Enterprise), and Claude Science is now in Claude.